**Q: I have two Claude Code terminals open on the same laptop, and one just sent the other a message. Did that go out to the internet and back, or how does it work?**

It stayed on your laptop. With cross-session messaging, the Claude Code feature that lets Claude in one of your sessions send text to another, a message between two sessions on the same machine never passes through Anthropic servers. On macOS and Linux it travels over a per-session socket. On native Windows it travels over a per-session named pipe.

The local route applies only when the target session runs on the same machine. Messages to your other machines or to cloud sessions do go through Anthropic servers. The feature requires Claude Code v2.1.224 or later on macOS and Linux, and v2.1.234 or later on native Windows.